**Starting points for building with the Fibery plugin**

The Fibery plugin for Claude accepts three kinds of starting point when a user wants a process set up in the Fibery work platform. The user can explain the process in their own words, begin from a process doc, or begin from a ready-made recipe like Shape Up. The examples in the plugin's marketplace listing include sprints and bug tracking, a content calendar, a company wiki, and a process that no template covers.